Twinkle Hub, a Claude marketplace listing that makes official open data queryable, names five typical uses. They are legal and regulatory research, policy analysis, tracking what an elected representative has said and proposed, procurement and property research, and fact-checking. The service supports this work with data from seven jurisdictions.